Hana is adding a small badge to her team's desktop coding assistant that should say how many jobs are working behind the scenes. She would like to be told when the number changes, with no timer of her own.

The TypeScript Agent SDK emits `SDKBackgroundTasksChangedMessage` (`type: "system"`, `subtype: "background_tasks_changed"`) whenever the set of live background tasks changes. That covers a task starting, completing or being killed, and a foreground agent being moved to the background. It also fires when a task's `description`, `ambient` or `parent_task_id` field changes, so a new message does not always mean a new count. The message requires Claude Code v2.1.203 or later.

Tasks marked `ambient` aren't part of the session's work and should stay out of activity indicators (the field needs Agent SDK v0.3.247 or later), so Hana filters them:

```typescript
if (message.type === "system" && message.subtype === "background_tasks_changed") {
  const badgeCount = message.tasks.filter((t) => !t.ambient).length;
  console.log(badgeCount);
}
```